**Async tools alongside beta features of the Claude API**

Async tools, which let an application mark a tool call as `"running"` and send its result later, work with the standard `client.messages.create` call and have no beta header. They can still share a request with a beta feature. Server-side `fallbacks` is an example: call `client.beta.messages.create` and send the beta header that belongs to `fallbacks`. Both requirements come from the added feature. A separate rule governs fallback models used with async tools, so check it before combining the two.